**Timeline of an olympiad proof in the math-olympiad skill, from first attempt to output**

This sequence follows the later stages of the Math Olympiad Solver, the skill in the math-olympiad plugin of anthropics/claude-plugins-official.

**First attempt: the tight-budget workflow.** Eight solvers spend about 15 minutes on pure reasoning. Deep mode is held in reserve for when this workflow abstains, on the view that the problem may need extra time rather than extra capability.

**After an ABSTAIN at the verify stage: step 6d.** One deep-mode agent, a single agent without a clock, is launched automatically, and the step cannot be skipped. It receives the problem statement, the best partial proof, the verifiers' gap descriptions and an instruction banning web access and bounding local computation. Only if this agent also abstains is the abstention written.

**If the proof cannot be fixed: step 7, calibrated abstention.** When 3 revise cycles all fail, the skill stops and reports in this form:

```
**Verdict**: no confident solution

**What was tried**: [approaches]
**What WAS proven**: [any lemma or partial result that survived verification]
**Where it breaks**: [the unfixed hole]
```

Guessing is forbidden, because a wrong confident answer is worse than an honest failure. The metric is conditional accuracy, which means being right whenever the skill says "solved."

**If correctness is established: step 8, the presentation pass.** A fresh agent takes the verified proof and, guided by `references/presentation_prompts.md`, looks for the simplest wording, decides which lemmas to inline or let stand alone, flags overkill and asks whether a 3-line hindsight proof exists.

**Final output.** The proof is delivered in LaTeX. When `scripts/check_latex.sh` returns 0, showing that `pdflatex` is available, `scripts/compile_pdf.sh` also builds a PDF.